**Product insists the last three turns survive our client-side compaction word for word. On Claude Haiku 5.5, what do I send for those turns, and what's the price?**

Send their text and tool calls, and strip their `thinking` and `redacted_thinking` blocks. Claude Haiku 5.5 has preserved thinking: the Claude API matches each replayed thinking block against the messages that preceded it, and your summary has replaced those messages.

The price is the reasoning in the retained turns. With a rolling keep-last-N design like yours, you pay it at every compaction, not once. To see how much it matters, compare the strip with `drop_block`, the setting under which the API drops mismatched reasoning after the edit point rather than failing the request.